**Timeline: what happens after you send an outcome (Claude Managed Agents beta, Python SDK)**

Follow one request from client code to its end. An outcome is a task plus a rubric, the Markdown criteria that define a finished artifact.

**Step 1: the calls leave the client.**

```python
session = client.beta.sessions.create(
    agent=AGENT_ID,
    environment_id=ENVIRONMENT_ID,
    async_tools={"type": "enabled"},
    title="Financial analysis on Costco",
)

client.beta.sessions.events.send(
    session_id=session.id,
    events=[
        {
            "type": "user.define_outcome",
            "description": "Build a DCF model for Costco in .xlsx",
            "rubric": {"type": "text", "content": RUBRIC_MD},
            "max_iterations": 5,
        }
    ],
)
```

Neither call sets a header by hand. Both are `client.beta.sessions.*` methods, so the SDK adds `managed-agents-2026-04-01` for them, and outcomes ask for nothing further.

**Step 2: the server acknowledges.** The same event comes back on the stream, now holding an `outcome_id` and a `processed_at` value that the server filled in.

**Step 3: the agent builds.** Receipt of the event is what starts it. The `description` supplies the job, so this code correctly sends no `user.message`.

**Step 4: the cycle turns.** The harness has the work graded against `RUBRIC_MD`, the agent revises, and grading happens again.

**Step 5: the cycle ends.** Three exits are possible. The spreadsheet may satisfy the rubric, the loop may reach its cap, or an interruption may cut the work short. Here the cap is five because the event says so. Without the optional `max_iterations` field it would be 3, and it can be raised no higher than 20. The `rubric` field, by contrast, cannot be dropped.